**Changing a chart without starting over**

Priya, a gym owner, got a membership chart from Claude that groups sign-ups by year. She needs to see the January rush, so she is about to open a new conversation and upload her file again.

She can stay where she is. The chart is a custom visual, which Claude generates inline in its response, and Claude can update or rebuild a custom visual as the conversation continues. Changes are requested the same way as text revisions. Priya can write, "Make the chart show monthly instead of yearly." Later, if Claude has laid out two equipment suppliers side by side and a new quote arrives, "add a third option to the comparison" asks Claude to extend that visual.

Custom visuals are in beta and available to all Claude users on web and desktop, in both chat and Cowork.